**A stray quote, a shorter string, and no error**

Take a tool argument meant to hold `She said "go" and left`, emitted with the inner quotes unescaped. A client on the Python or TypeScript Claude SDK may receive an ordinary-looking object whose string ends at the first inner quote, and nothing is thrown. Junk after the JSON vanishes just as quietly. This happens with `eager_input_streaming` tools, whose input the Claude API leaves unvalidated, because both SDKs build the object from `partial_json` using a tolerant partial-JSON parser. Exceptions are an unreliable detector here, so the input needs a schema check.